# Design note: the URL allowlist for HTTP hooks in Claude Code

## Purpose

HTTP hooks are Claude Code hooks that target a URL. With no configuration, any URL is permitted, because `allowedHttpHookUrls` is unset by default. Setting the key narrows the possible targets to a list of URL patterns in which `*` acts as a wildcard.

```json
{
  "allowedHttpHookUrls": ["https://hooks.example.com/*", "http://localhost:*"]
}
```

The first pattern admits every URL under `https://hooks.example.com/`. The second admits any `http://localhost` URL.

## Coverage

Where the key is placed determines which hooks it governs. Hooks that the organization deploys are covered when the key is in managed settings. Other hooks are covered when it is in any settings file.

## Merging

The arrays from different settings files are merged into one list. Claude Code runs a covered hook only when the hook's URL matches some pattern in that merged list. Reviewing a single file therefore does not show the full set of allowed targets.

## Hostname comparison

Matching follows the way DNS treats names. Letter case in the hostname does not matter, and the trailing dot of a fully qualified domain name makes no difference: `hooks.example.com.` and `hooks.example.com` count as the same host. One pattern serves both spellings.

## Agent SDK exception

The Agent SDK has both a `managedSettings` option and a `settings` option. Claude Code ignores an `allowedHttpHookUrls` list with entries when it arrives through `managedSettings`. Such a list belongs in the `settings` option.